A freelance web developer is about to push her Claude Code plugin to a shared repository. While testing, she pasted her access key straight into the settings file, and she also put it in the setup notes as an example.

The `mcp-integration` skill in the plugin-dev plugin (anthropics/claude-plugins-official) has token management rules for MCP (Model Context Protocol) configurations that rule out both. Tokens should never be hardcoded in configuration, committed to git or shared in documentation. Instead, the skill says to use environment variables for tokens, document the required variables in the README, and let the OAuth flow handle authentication.

She can replace the pasted key with a variable reference:

```json
"headers": {
  "Authorization": "Bearer ${API_TOKEN}"
}
```

Her README then lists `API_TOKEN` as a required variable without giving its value.